An API key pasted as a string literal nearly got committed to the repository of an airline-miles planner for Mac. The developer wants a first Claude call in Swift that keeps the key out of the code.

The quick-start pattern for Claude for Foundation Models, the beta package for Apple's Foundation Models framework on the OS 27 betas, pulls the key from the `ANTHROPIC_API_KEY` environment variable:

```swift
import FoundationModels
import ClaudeForFoundationModels

let model = ClaudeLanguageModel(
  name: .sonnet5,
  auth: .apiKey(ProcessInfo.processInfo.environment["ANTHROPIC_API_KEY"] ?? "")
)

let session = LanguageModelSession(model: model)
let response = try await session.respond(to: "Plan a 4-day trip to Buenos Aires.")
print(response.content)
```

`ClaudeLanguageModel` names the model and credential, the session sends the prompt, and `response.content` holds the reply. An unset variable leaves the key as an empty string. The `.apiKey` mode is for development; shipping takes App Attest or a proxy on his own back end.